A startup founder is about to post a packed plan where others can read it and asks herself exactly whose code ended up inside the file. The question matters because the packer of the html-plan plugin (anthropics/claude-plugins-community), `pack.mjs`, embeds code from the repository into the page.

The packer has three behaviours that bear on this. It reads nothing outside the folders given with `--root` and the folder the page sits in. It refuses files that look like they hold a secret. And it ends its run by listing every file whose code is now inside the page.

The html-plan blocks reference asks the author to act on that last output: "Check that list before you publish or share." The founder should read the list printed at the end of the run before posting the file.